**Do `/ship` and `/steward` in Claude Code need their own rules file, separate from PR Steward's?**

No. The `/ship` and `/steward` commands in Claude Code read the same file that PR Steward, the agent that works on GitHub pull requests, uses for repository-wide instructions:

```text
.claude/skills/steward/SKILL.md
```

One file therefore serves both PR Steward and those two commands. The copy of the file that gets used does differ. To set PR Steward's behavior for everyone in a repository, you merge the file to the default branch. During a watch in Claude Code, Claude follows the copy of the file that is in your checkout.